Hana's admin page for a tutoring service saves a lesson note to a memory store on Amazon Bedrock, then shows the saved text from the response as confirmation. The save succeeds, yet the confirmation box is blank because `content` comes back as `null`.

The cause is a default in the Claude API's beta Create a Memory endpoint on Amazon Bedrock, which adds a memory (a text document at a path) to a store. The optional `view` query parameter decides whether the response includes the memory's `content`. On create operations it defaults to `basic`, which returns `content` as `null`. To get the text back in the same call, Hana sets `view=full`:

```
POST /anthropic/v1/memory_stores/{memory_store_id}/memories?view=full
```

With either view, `content_size_bytes` and `content_sha256` are set in the response.